The thesis-tracker skill belongs to the equity-research vertical plugin in Anthropic's GitHub repository anthropics/financial-services, where its instructions live at `plugins/vertical-plugins/equity-research/skills/thesis-tracker/SKILL.md`. Its job is to maintain and update investment theses, meaning the stated reasoning behind holding or watching a stock. It covers both portfolio positions and watchlist names, and it tracks key data points, catalysts and thesis milestones over time.